`BetaManagedAgentsEventParams` is the type of an outgoing event in the C# SDK for Claude Managed Agents (beta). User messages, tool confirmations and custom tool results can all be passed as this type. Put the value in the `Events` list given to `client.Beta.Sessions.Events.Send`, along with the session's ID. The event types are in the namespace `Anthropic.Models.Beta.Sessions.Events`, and the method adds its beta header itself.

```csharp
using Anthropic.Models.Beta.Sessions.Events;

Task Send(BetaManagedAgentsEventParams e) =>
    client.Beta.Sessions.Events.Send(session.ID, new() { Events = [e] });
```